**Q: Surely any cost cut means worse answers. Is there a case on the Claude API where both improved?**

Data files are a clear one. Anthropic tested a data task of 25 questions and passed the files to Claude through code execution. Cost dropped by 92%, the work finished faster, and all 25 answers were correct, compared with 7 correct without it. Keep one condition in mind when quoting the saving: the 92% was measured with prompt caching turned off. It also comes from a single 25-question task, so run the same comparison on your own files and record cost per task next to the score.